# Troubleshooting: archiving an MCP tunnel through the Claude Admin API

These entries cover `POST /v1/organizations/tunnels/{tunnel_id}/archive`, the Claude Admin API's beta Archive Tunnel endpoint. It is deprecated and will be removed after a migration window.

**The connection dropped, and it is unclear whether the tunnel was archived.**
Send the request again. If the first call succeeded, the second changes nothing and returns the tunnel.

**The response is HTTP 403.**
Look at `error.details.error_code` in the response body. This endpoint has one specific code, `sandbox_egress_restricted`, which comes with status 403. The endpoint can also return the API's general HTTP errors, so read the body and do not rely on the status alone.

**The wrong tunnel was archived.**
It cannot be restored. Archival is irreversible, and the single operation has already archived all of the tunnel's non-archived certificates, invalidated its tunnel token and retired its hostname.

**The old hostname is needed again.**
A tunnel's `domain` is the hostname Anthropic assigned to it, such as `a1b2c3d4.tunnel.anthropic.com`. Each one is globally unique and is never reused, even after archival, so no later tunnel receives it.

**It is unclear which MCP server URLs relied on the tunnel.**
Compare each URL's host with the tunnel's `domain`. A tunnel routes the MCP server URLs whose host is a subdomain of that value. Those URLs point at a retired hostname once the tunnel is archived.